**Q: How does a change to data retention show up in Claude's Compliance API? Is it just a number of days?**

It is a list of objects, not a single number. When an organization's data retention periods change, `GET /v1/compliance/activities` returns a `claude_organization_settings_updated` activity whose `updates` array includes an entry of type `data_retention_periods`. Its `current_value` (right after the change) and `previous_value` (right before it) are each an optional array of objects, or null.

Every object in `current_value` has three fields: `data_type`, the kind of data it covers; `duration`, a number; and `timescale`, which can be `"day"`, `"month"` or `"indefinite"`. One such object could be:

```json
{"data_type": "chat", "duration": 30, "timescale": "day"}
```